# Prompt Engineering and Prompt Evaluation for Claude Applications

A good prompt is only the start of a dependable application built on Claude. Two separate disciplines carry the work further, and a developer needs both. Prompt engineering supplies techniques for crafting better prompts. Prompt evaluation measures how well those prompts actually work.

## Prompt engineering: the craft

Prompt engineering is a set of best practices for writing and improving prompts. Its aim is that Claude understands exactly what is being asked and how it should respond. Two of its many techniques are multishot prompting, in which the prompt includes several examples, and structuring the prompt with XML tags.

## Prompt evaluation: the measurement

Prompt evaluation is automated testing. It produces objective metrics on whether a prompt is effective, so a developer does not have to guess. Evaluation supports three activities:

1. Testing a prompt against expected answers.
2. Comparing different versions of the same prompt.
3. Reviewing outputs for errors.

## Telling them apart

| Question a developer asks | Discipline that answers it |
|---|---|
| How can this request to Claude be written more clearly? | Prompt engineering |
| Which technique, such as XML tags, could be applied here? | Prompt engineering |
| Do the outputs match the expected answers? | Prompt evaluation |
| Is version B of the prompt better than version A? | Prompt evaluation |
| Where do the outputs contain errors? | Prompt evaluation |

Adding XML tags to a prompt is an act of engineering. Scoring the tagged prompt against the untagged one is an act of evaluation.